**Why a shared Claude Code transcript may end up as a local archive**

On a third-party provider, in a Claude apps gateway session, or without any Anthropic credentials available, agreeing to share a session transcript produces an archive saved locally. Outside those three cases, the transcript is uploaded to Anthropic. Both paths begin the same way: the user accepts a request to share the transcript from a Claude Code survey prompt, for example the session quality survey.